A platform engineer who runs his company's model gateway spots something odd in its logs: some requests from Claude Code show up in pairs. Around the same time, developers mention a warning that starts with `Streaming response ended before any complete data was received`.

The two observations have one explanation. When a streaming response finishes with no usable data, Claude Code re-sends the request without streaming, so each affected request goes out twice: the empty streaming attempt and the retry. The usual cause is a proxy or gateway that consumes or transforms the streaming response body on its way back.

The repair belongs in the network path. He configures every proxy or gateway between Claude Code and the model provider to pass streaming response bodies, and their headers, through unmodified.